A beekeeper who codes on weekends has a Python app that turns hive inspection notes into summaries with Claude. He wraps each request in print statements to see that it ran, and he would like a proper trace record without signing up for a monitoring service.

The Anthropic SDK's OpenTelemetry support can print such records, called spans, to the terminal. After `pip install --upgrade anthropic` and `pip install opentelemetry-sdk`, he registers a tracer provider, the object that creates spans and hands them to an exporter, and then makes one call:

```python
from anthropic import Anthropic
from opentelemetry import trace
from opentelemetry.sdk.trace import TracerProvider
from opentelemetry.sdk.trace.export import ConsoleSpanExporter, SimpleSpanProcessor

provider = TracerProvider()
provider.add_span_processor(SimpleSpanProcessor(ConsoleSpanExporter()))
trace.set_tracer_provider(provider)

client = Anthropic()

message = client.messages.create(
    model="claude-opus-5-6",
    max_tokens=1024,
    messages=[{"role": "user", "content": "Hello, Claude"}],
)
print(message.content)
```

`Anthropic()` takes no tracing arguments here. One span appears on the console, named `anthropic.messages.create`.